**`MessageContentParam` in the Claude API Java SDK v3**

`MessageContentParam` is the top-level class that replaces the nested `MessageParam.Content` in v3 (API version `2026-10-21`). Its block-related method names change as well. The `BlockParams` part, which was `BetaContentBlockParams` in beta, becomes `ContentBlockParams` in `ofBlockParams`, `blockParams()`, `isBlockParams()`, `asBlockParams()`, and the visitor's `visitBlockParams`. For example, `ofBlockParams` is now `ofContentBlockParams`, and `isBlockParams()` is now `isContentBlockParams()`.